The context window and max output of Claude Opus 4.5 are 200K tokens and 64K tokens respectively. In words, 200K tokens comes to roughly 150k. The 64K output figure is the limit on the synchronous Messages API. For modalities, this deprecated model accepts both text and images in a request, and what it returns is text only.